Waiting on stacked checks frustrates Ben, a build engineer whose approval rule has three exceptions, each depending on a different automated question. They seem to start one after another. In Claude Approvals (public beta for Team and Enterprise plans), those exceptions are overrides, conditions that replace a rule's verdict, and the questions are classifiers. The `run` setting controls their order.

With `run: sequential`, the default, an override's classifiers normally wait for the overrides above it. With `run: parallel`, they can all start at once. The trade-off is cost: each run that calls a model is billed to the organization's usage credits, and parallel order can bill runs that no verdict needed. If Ben cares more about spend than waiting time, he keeps the default.